Renderer mode is a value that `/scaffold-commerce-agent` (commerce-builder plugin) records for each surface, whether a UI, a text-only channel, a console, or headless. It is `components` when the surface renders `ui` events and `text` when the shell formats each payload as text. For a shopping agent, the command also asks what completes the purchase after the `checkout` card: the app's own checkout route, the platform's hosted checkout URL, or one handoff per seller on a marketplace. The URL comes from `StorefrontBackend.checkout_handoff` or from the host at render time.